An enlarged-crop tool, meaning a tool that returns a chosen region of an image cropped and enlarged, does more for Claude Fable 5.1 than show detail. It also scales test-time compute with image tokens. Test-time compute is the computation a model uses while working out its answer, and image tokens are the tokens that represent images in the model's context. The crops that the tool returns are images, so the model has more visual material to work with as it examines specific regions.